The `managed-agents-onboard` subcommand opens the onboarding flow of the `claude-api` skill, an open-source Agent Skill for building applications with the Claude API. That flow is meant for setting up a new agent on Claude Managed Agents (beta), the Anthropic-hosted surface for server-managed stateful agents. It takes the form of a walkthrough driven by an interview.

```text
/claude-api managed-agents-onboard
```